**Three helper functions, one import**

Over a few weeks, an auction house's developer wrote three helpers for a lot-description agent: one picks the folder to work in, one checks paths, and one fetches skill files. The agent uses Claude Managed Agents (beta) with a self-hosted Python worker.

All three jobs belong to `AgentToolContext`, the execution context for tool calls. It defines the working directory, defines the path policy, and can download the session's skills. In Python it comes from `anthropic.lib.tools.agent_toolset`, the module that also provides the function returning the standard tools:

```python
from anthropic.lib.tools.agent_toolset import (
    AgentToolContext,
    beta_agent_toolset_20260401,
)
```

Code that uses the session tool runner sets up the context itself, whereas `EnvironmentWorker` manages it automatically. The path policy (`allowed_roots`, `read_only_roots`) is a guardrail for the file tools only. It is not a sandbox and leaves `bash` unconstrained.